**We added ML-DSA-65 support to our homegrown transparency log checker. Is one valid signature of either kind good enough?**

Not for a verifier with that support. When your own verifier for Anthropic's Access Transparency log (beta) can check ML-DSA-65, it should require the ML-DSA-65 signature as well as the ECDSA one, rather than treating them as alternatives.

There is a short allowance at the start. Checkpoints, the signed statements committing to the log's entries, carry both signatures when served from February 5, 2027, but before February 12, 2027, your verifier should still accept a checkpoint that lacks the ML-DSA-65 signature. A checkpoint seen on February 8 with only a valid ECDSA signature therefore passes. Teams running `axt-verify` have nothing to configure for this.